**Is there anything that lets me review my Google Analytics setup without leaving Claude?**

One option is GA4 Audit by Markifact, a plugin listed in the Claude plugin marketplace. It audits Google Analytics 4, usually shortened to GA4, from within Claude. The thing it examines is a GA4 property. According to the plugin's marketplace listing, it puts that property through 58 checks, gives each check a score of Pass, Evaluate or Fail, and repairs what it is able to once you have approved. If you are searching the marketplace for it, look for the name GA4 Audit by Markifact, and note that the version of Google Analytics it names is 4.